# Worked example: moving a memory-backed Managed Agents session from cloud to self-hosted

A team's agent reads two memory stores while running in a Managed Agents cloud environment. They want its tools to execute in their own containers, one per session, through a self-hosted environment. Here is what stays and what changes.

**Availability comes first.** The team confirms that they use neither Claude Platform on AWS nor Claude Models on Google Cloud (Anthropic managed), since self-hosted sessions cannot use memory stores on those two platforms.

**The attachment stays the same.** The list passed as `resources` at session creation carries over untouched, and the session's `environment_id` now names the self-hosted environment. In Python:

```python
resources = [
    {"type": "memory_store", "memory_store_id": preferences_id, "access": "read_only"},
    {"type": "memory_store", "memory_store_id": glossary_id, "access": "read_only"},
]
```

Two stores fit well within the limit of 8 for a session.

**The way files appear changes.** On cloud, the agent worked against a live FUSE filesystem that Anthropic mounted. Self-hosted, the SDK worker fetches a working copy of each store and synchronizes it. That worker is `EnvironmentWorker`, or its method for one claimed item: `handle_item()` in Python, `handleItem()` in TypeScript, `HandleItem()` in Go. The team therefore makes `EnvironmentWorker(...).handle_item()` the container entrypoint, because `ant beta:worker run` is not an option for sessions with stores attached.

**A credential now has to be delivered.** Each work item carries `work.secret`, which the team's orchestrator injects as `ANTHROPIC_WORK_SECRET`. The worker in the container authenticates with this per-session credential, memory store access included. The orchestrator gives each secret only to the sandbox for its own session and excludes it from all logging.